A ferry timetable app's developer has sketched two network calls for each nightly check of Anthropic's access records: one for the newest signed summary of the log, and another for evidence that the log only grew.

After the first run, one request covers both. In the Access Transparency transparency log (beta, served through the Compliance API), the signed summary is a checkpoint, and the consistency proof response carries the latest checkpoint together with the proof. The developer requests the proof from the tree size saved on the last run and takes the new checkpoint from that response.

The checkpoint is still untrusted, so its origin line and signatures are checked first. Then, if the new tree size is larger than the saved one, the verifier checks the RFC 9162 consistency proof from the saved size and root hash to the new size and root hash.